While testing an invoice-categorizing service, a C# developer wants one particular Claude request sent to a different address and given a 42-second limit. Every other setting should stay as it is, and she would like to avoid spelling them all out again.

In the Anthropic C# SDK, `WithOptions` takes a lambda that receives the options and returns the modified ones. A C# `with` expression is a way to construct that result while naming only the properties that change, in this case `BaseUrl` and `Timeout`:

```csharp
using System;

var message = await client
    .WithOptions(options =>
        options with
        {
            BaseUrl = "https://example.com",
            Timeout = TimeSpan.FromSeconds(42),
        }
    )
    .Messages.Create(parameters);
```

`client` is her `AnthropicClient`, and `parameters` is the `MessageCreateParams` for the invoice request. She replaces `https://example.com` with her test address and chains `.Messages.Create` straight onto the `WithOptions` call. The original client remains unchanged.